After an hour of brainstorming about next term's science fair, a middle school teaching team has dozens of scattered notes and no plan. Priya has to bring something presentable to the principal, and she would rather not sort and retype it all by hand.

If the team brainstorms in Claude Whiteboards, the shared board where a team works with Claude, Anthropic's changelog names three things Claude can do there. Claude can group everyone's notes by theme, which deals with the scatter. It can map out a plan, which covers the missing next steps. It can also turn the board into a doc or deck, which gives Priya either a written document or slides for her meeting.

Claude Whiteboards is generally available, having left the beta it entered in November.